Weather forecasts at a hyper-local scale, delivered with real-time alerts and detailed updates, are available to Claude users through a plugin in the Claude marketplace. That plugin is AccuWeather®, and this description of its forecasts comes from its own marketplace listing, which presents it for hyper-local forecasts and alerts and lets people add it to Claude.